**Q: SaaS product, all in the cloud. Local or remote MCP server for Claude?**

Remote. A remote MCP server is hosted on the internet, and web services and cloud applications are the integrations it suits. MCP, the Model Context Protocol, is the open standard behind Claude's connectors, so people who add your hosted server to Claude will see it as a connector. The other type, a local MCP server, runs on the user's device and is meant for desktop integrations and local tools. If you need somewhere to run a remote server, Cloudflare hosting support with OAuth is one of the starting resources for building with MCP.